**Approval templates in the Workfront plugin for Claude: I can create and edit them, not just look them up, correct?**

Correct. The Adobe Workfront plugin for Claude handles approval templates with four tools, two for finding templates and two for changing them. On the lookup side, `approvals_list_templates` lists templates and `approvals_search_template_by_name` searches for one by its name. For changes, `approvals_create_template` creates a template and `approvals_update_template` updates an existing one. A separate tool, `approvals_create_approval_from_template`, creates an approval from a template. All of these names appear on the plugin's listing in the Claude marketplace, among the tools that share the `approvals_` prefix.